# Filter for the screen, never for the history

A Python agent on the Claude Messages API uses each response twice: once to show something to a person, and once to build the next request. Progress updates, which are Claude's short notes between tool calls, make the two jobs easy to confuse. This page assumes `claude-fable-5-2` with `thinking.display` set to `"updates"` and the `thinking-display-updates-2026-08-18` beta on every request, since the setting is in beta.

**The screen gets a selection.** In this mode only progress updates have text, and reasoning blocks are empty. The display rule is to show each thinking block that has text.

```python
for block in response.content:
    match block.type:
        case "thinking" if block.thinking:
            print(f"Update: {block.thinking}")
        case "tool_use":
            print(f"Tool call: {block.name}")
        case "text":
            print(block.text)
```

An empty thinking block fails the guard and matches no other case, so nothing prints for it. The `"text"` case matters in the middle of a task too, because `claude-fable-5-2` can write a short remark as a text block. It can also skip the update, even when the system prompt asks for one before each call, and then the loop prints only the tool call.

**The history gets everything.** The guard decides what to print and has no role in building `messages`. The response returns to Claude as one complete assistant turn, with its thinking blocks kept, including the ones that the loop didn't print. A user turn follows with a `tool_result` block, whose `tool_use_id` must match the `id` of the `tool_use` block that it answers.